While tidying a project, a student duplicated a few files, and his file manager gave the duplicates names with "copy" or a number attached. One was a duplicate of a key file. Before asking Claude Code for a review that uploads files, he wondered whether the altered name would get the duplicate sent along with the code.

The command in question is `/ultrareview`, whose uploads leave key files on the user's machine. Claude Code 2.1.280 improved those uploads so that renamed copies of key files also stay on the machine. The changelog gives two examples of such names:

```
id_rsa copy
kubeconfig (1).yaml
```

On 2.1.280, a duplicated key file named like these is kept out of the upload.